**Where to read the full text of a worktree path block in Claude Code**

The location of the full message depends on what was blocked for having a path that can't be safely resolved. For a command in a worktree-isolated session, look in the command output, where the message closes with `re-run the command from its direct symlink-free path`. For a file edit, press `Ctrl+O` to open the transcript view, since the conversation view carries only `Error editing file`. Both blocks come from Claude Code's worktree-isolation guard, which protects the shared checkout.